Overwriting the line seemed like enough. A developer on a parcel-tracking bot had noticed a courier's API key in the agent's saved notes and replaced it with blank text, but the earlier wording still shows up in the file's history.

In Claude Managed Agents memory stores (public beta), each mutation creates an immutable memory version, so an edit leaves earlier snapshots intact. Redaction is the tool that scrubs one. It is meant for leaked secrets, PII and user-deletion requests. With the Python SDK:

```python
client.beta.memory_stores.memory_versions.redact(version_id, memory_store_id=store.id)
```

The call takes one version, so he repeats it for every version containing the key. For a secret already written, the full remedy is to delete the memory and redact the affected versions. Keys and tokens never belong in a store, since memories are returned verbatim into later sessions; vault `environment_variable` credentials are the place for them.